Moving an approved design back into production without rebuilding it is the end point of the workflow that one Claude marketplace plugin lays out. Before that step come two others: product context is brought onto a design canvas, and the user interface is explored and refined there. This sequence is how the listing for the Wonder design plugin presents its use with Claude.